**`identity.source: gateway-oidc`**

`identity.source: gateway-oidc` appears on each OpenTelemetry export from a Claude Code session signed in to a Claude apps gateway through `/login`. On those sessions the CLI stamps exports with the authenticated identity. `user.id` is the identity provider (IdP) subject, `user.email` is the signed-in email, and `user.groups` carries IdP group membership as a comma-separated string. Claude Code applies the gateway identity last, so any `user.*` or `identity.*` keys set through `OTEL_RESOURCE_ATTRIBUTES` are ignored on those sessions.